**Q: I'm on the Anthropic C# SDK 12.44.0 and want to get rid of a Skill. Will its old versions stick around after I delete it?**

No, they go with it. In C# SDK 12.44.0, released August 27, 2026, `client.beta.skills.delete()` deletes a Skill together with all of its versions, so be sure you no longer need any of them.

This came with a broader change to `client.beta.skills`: it stopped sending the `skills-2025-10-02` beta header and started returning the same shapes as `client.skills`. Python 1.2.0, TypeScript 0.122.0, Go 1.68.0, Java 2.59.0, and Ruby 1.67.0 made the same change. Requests that still include the `skills-2025-10-02` header keep receiving the beta shapes.